**Q: My understanding is that claude-for-legal's impact assessment digs deeper for a system already running at scale than for one still on the drawing board. Is that so?**

A: Yes. In the `aia-generation` skill of the AI Governance plugin in Anthropic's claude-for-legal repository, deployment stage changes the assessment. A proposed system gets a design review, which asks whether it can be built safely. A pilot gets that design review plus a "before you scale" gate. A live system gets both a retrospective impact check on whether it has caused harm and a go-forward review. A system that is live and scaled gets all of these, plus a remediation plan if issues are found, because, in the skill's words, "you can't just turn it off."